# A Conversation About MCP Basics

*A developer new to the Model Context Protocol (MCP) asks a colleague about building for Claude.*

**New developer:** What does MCP actually give an assistant like Claude?

**Colleague:** A standardized way to do four things. Claude can connect to external tools and services, access data from various sources, and perform actions on behalf of users, and the standard also covers maintaining security and user control.

**New developer:** Our server should let Claude read customer records and contract documents. What does MCP call those?

**Colleague:** Resources. A resource is data Claude can access, and files, documents, and records are the usual examples.

**New developer:** We also want a ready-made interaction for drafting a renewal summary.

**Colleague:** That one is a prompt. In MCP, prompts are predefined interactions for specific tasks. Drafting a renewal summary is a specific task, so you define that interaction ahead of time and expose it from the server next to your resources.

**New developer:** Does the server have to live on the internet?

**Colleague:** No, there are two options. An MCP server runs either on the user's device, which is local MCP, or on the internet, which is remote MCP. Where it runs determines which integrations it suits.

**New developer:** Our records sit in a web service.

**Colleague:** Then remote MCP is the match, since web services and cloud applications are its use case.